Published as a PDF, the Claude Haiku 3.5 and Sonnet 3.5 System Card documents two models in detail: Claude Haiku 3.5 and Claude Sonnet 3.5. The file is hosted on `www-cdn.anthropic.com`, at https://www-cdn.anthropic.com/c7822cdc35ad788ec87e14b3a9d45010f1f86c38.pdf. The Model cards page of the Claude Platform documentation links to it as one entry for both models.